**Migration note: changing model or cloud without losing the text editor tool**

Teams that let Claude view, create and edit files through the text editor tool should check support before moving to another model or platform.

*Checking the target model.* These models support the tool:

- Opus: claude-opus-5-6, claude-opus-5-5, claude-opus-5, claude-opus-4-8, claude-opus-4-7, claude-opus-4-6, claude-opus-4-5-20251101
- Sonnet: claude-sonnet-5-6, claude-sonnet-5-5, claude-sonnet-5, claude-sonnet-4-6
- Haiku: claude-haiku-5-5, claude-haiku-4-5-20251001
- Fable: claude-fable-5-2, claude-fable-5-1, claude-fable-5
- Mythos: claude-mythos-5-2, claude-mythos-5-1, claude-mythos-5, claude-mythos-preview

A move from claude-opus-4-6 to claude-sonnet-5-6 or to claude-fable-5-2 therefore stays within supported models.

*Checking the target platform.* The tool's status is stable, not beta, on all seven of its platforms: the Claude API, Amazon Bedrock, Amazon Bedrock (bedrock-runtime), Claude Platform on AWS, Claude Models on Google Cloud in both its Anthropic-managed and Google-managed forms, and Microsoft Foundry. It is also eligible for zero data retention (ZDR), with the exception that restrictions apply to Covered Models.

*Checking the tool definition.* In a Messages API request, the tool is an entry in the `tools` list:

```json
{
  "type": "text_editor_20250728",
  "name": "str_replace_based_edit_tool"
}
```

The schema comes from Anthropic, so the entry consists of a versioned type and a name. An optional `max_characters` value, which controls truncation when large files are viewed, may be added with `text_editor_20250728` or a later version.